Lena maintains a data pipeline and has a pull request that she wants Claude to look at now. She doesn't remember how her repository's review timing was configured, and she considers messaging an admin to ask for a change just for this one case.

With Code Review, the Claude feature for Team and Enterprise plans that reviews GitHub pull requests, she doesn't need to wait. Each repository has a setting for when reviews run, and an Owner can change it once Code Review is turned on. No matter which option is in place, a person with write access to the repository can start a review by leaving this comment on the pull request:

```
@claude review
```

Lena has write access, so the comment is enough. If the team wants different timing in general, that request goes to an Owner.